The `anthropic` key under `networkPolicy.egress` receives the forward proxy's port and IP ranges when a Claude Enterprise MCP tunnel's Helm install uses a forward proxy together with the chart's egress policy. An install that doesn't use the egress policy leaves `networkPolicy` out of its forward proxy values. When the policy is on, list your MCP servers under `mcpServers` as well.

```yaml
networkPolicy:
  egress:
    enabled: true
    anthropic: {port: 3128, cidrs: [10.20.0.15/32]}
```